A ski resort posts its morning snow report through an old desktop program. The developer automating it with `claude-opus-5-6` expected one instruction per reply, and suspects a bug when a single response asks for a click, some typed text and a screen capture all together.

It is a batch action, a normal part of the computer use tool (`computer_toolset_20260801`) on the Claude API. Claude can plan a short run of desktop steps and send them as several `tool_use` blocks in one response, here `left_click`, `type` and `screenshot`, each marked `"toolset_name": "computer"`.

The response has the same shape as parallel tool use, where several calls arrive at once. What differs is execution. The application performs batch blocks one at a time, in the order they appear in `content`, and never concurrently, so the snow depth is typed only after its field has been clicked.